On the day a planned key rotation switches over, a verifier of the beta Access Transparency log insists on whichever ECDSA key the checkpoint names, old or new. The general rule is to demand the keys Anthropic's Published key fingerprints table shows as signing on the fetch date, minus those with unsupported algorithms. The ML-DSA-65 key is also omitted before February 12, 2027. The contents of the key set served by the Compliance API do not change this list, whose members are called the required keys.